**`after_id` and `before_id` in List Message Batches**

`after_id` and `before_id` are the two pagination cursors of the Claude API's List Message Batches endpoint (`GET /v1/messages/batches`, beta reference). Both are optional string query parameters whose value is the ID of an object. With `after_id`, the endpoint returns the page that comes immediately after that object. With `before_id`, it returns the page that comes immediately before it.

```bash
curl "https://api.anthropic.com/v1/messages/batches?after_id=msgbatch_013Zva2CMHLNnXjNJJKqJ2EF" \
    -H 'anthropic-version: 2026-10-21' \
    -H "Authorization: Bearer $ANTHROPIC_API_KEY"
```